# Checklist before adding the advisor tool to agents on Haiku 4.5, Sonnet 4.6 or Opus 4.6

A team with agents on these three Claude models wants to add the advisor tool (beta header `advisor-tool-2026-03-01` on the Claude API), which lets the working model, called the executor, consult an advisor model during generation. The team would like to pick advisors from models it already knows. These checks show what is allowed.

- [ ] **Keep Claude Haiku 4.5 in the executor role.** It is absent from every list of supported advisors, including its own. Claude Haiku 5.5 is a different case and can advise some executors.
- [ ] **Limit `claude-sonnet-4-6` to two executors.** As an advisor it works for Sonnet 4.6 and Haiku 4.5 only, so it cannot serve the Opus 4.6 agent.
- [ ] **Consider `claude-opus-4-6` for all three agents.** It advises Opus 4.6, Sonnet 4.6 and Haiku 4.5, and no other executor.
- [ ] **Look at `claude-sonnet-5` or `claude-haiku-5-5` for more room.** Either one advises those three executors plus Haiku 5.5 and Sonnet 5, five in total. The Haiku 4.5 agent could later move to Haiku 5.5 and keep the same advisor, which is not true of an Opus 4.6 advisor.
- [ ] **Confirm each pair against the executor's list.** The general rule sets two minimums for the advisor's capability, the executor's level and that of Claude Sonnet 4.6. The executor's supported advisor models give the exact set.

This Python definition is valid for all three agents:

```python
tools = [
    {
        "type": "advisor_20260301",
        "name": "advisor",
        "model": "claude-haiku-5-5",
    }
]
```